A debate-practice app is comparing an older model, `claude-sonnet-4-6`, with `claude-fable-5-2`. The developer wants latency and token numbers for both and wonders whether request tracing covers each one, and whether it is still experimental.

OpenTelemetry tracing for Claude, from the Claude API and the Anthropic SDK, has stable status, and both models are supported. The complete list:

- **Fable:** `claude-fable-5-2`, `claude-fable-5-1`, `claude-fable-5`
- **Mythos:** `claude-mythos-5-2`, `claude-mythos-5-1`, `claude-mythos-5`, `claude-mythos-preview`
- **Opus:** `claude-opus-5-6`, `claude-opus-5-5`, `claude-opus-5`, `claude-opus-4-8`, `claude-opus-4-7`, `claude-opus-4-6`, `claude-opus-4-5-20251101`
- **Sonnet:** `claude-sonnet-5-6`, `claude-sonnet-5-5`, `claude-sonnet-5`, `claude-sonnet-4-6`
- **Haiku:** `claude-haiku-5-5`, `claude-haiku-4-5-20251001`

The developer can set up SDK tracing in code, API tracing through the Claude Console or Admin API (Admin permission required), or both. Token usage appears under any of the three arrangements.